**The `caller` field**

`caller` is a field of the tool use blocks for the computer toolset in the Claude Messages API, the objects that represent a call to an action such as `key` or `hold_key`. Its type is `ToolUseCaller`. It states which party invoked the tool call, and there are two possibilities: the model invoked it directly, or a server tool invoked it on the model's behalf.

```
ComputerHoldKeyToolUseBlock
  caller: ToolUseCaller
```